**Connect new (Claude Tag Slack settings)**

**Connect new** opens the dialog for pairing another Slack workspace with a Claude organization. It is under **Connected workspaces** on the **General** tab of **Claude's access > Channels > Slack**, at claude.ai/admin-settings/claude-tag/channels/slack. Paste the pairing code that Claude sends in reply to `@Claude connect` in the new workspace. When the code is accepted, click **Next**, work through the remaining steps, and click **Launch Claude** on the last one. You must be an Owner in the Claude organization and a Workspace Admin (or Grid Org Admin) in Slack.